**The LSP tool in Claude Code**

The LSP tool gives Claude Code access to code intelligence features. LSP is short for Language Server Protocol. The features named for the tool included go-to-definition, find references and hover documentation. Claude Code added it in version 2.0.74, which was released on December 19, 2025.